Two P/E figures must appear in the competitor comparison table of one single-company earnings preview: a Last Twelve Months version and a Next Twelve Months version. They carry the labels LTM and NTM, and every other valuation ratio in the report needs one of those labels too, since "trailing" and "forward" are banned terms. Both requirements come from the Ratio Nomenclature Rule in `earnings-preview-single`, a skill in the S&P Global plugin.